On her sprint board, a developer at a bike-sharing company has a ticket to write a scheduled script that purges old files from the Google Cloud Storage bucket connected to the company's Claude workspace. She can close the ticket without writing anything.

The bucket is customer-owned storage for Enterprise Frontier Safeguards (EFS), a beta feature of Claude Platform, and it holds the workspace's Sealed Safety Data. On Google Cloud Storage, the bucket's own lifecycle rules do the removal: each object of Sealed Safety Data is deleted after it is 28 days old.

Those rules must stay exactly as they are. If she wanted a shorter or longer window, editing the lifecycle rules would be the wrong move, because they aren't to be changed. The 28-day rule describes Google Cloud Storage buckets; Amazon S3 buckets are cleared in a different way.